Halfway through a refactoring session, a freelance web developer notices red text in the footer of Claude Code: `Auto-update failed · Run claude doctor`. The fix for that footer message is to run the update from the shell:

```bash
claude update
```

If the update itself fails, its message shows what to do next. `Release verification failed for Claude Code` is fixed by running `claude update` or `claude install` again.

Two messages describe a download that did not finish: `The connection dropped while downloading the update` and `Download timed out: exceeded the total deadline`. For either, run the update again or set your proxy. Behind a corporate proxy, the address goes in `HTTPS_PROXY` and `HTTP_PROXY`:

```bash
export HTTP_PROXY=http://proxy.example.com:8080
export HTTPS_PROXY=http://proxy.example.com:8080
```

The developer, working from a café with patchy Wi-Fi, gets the dropped-connection message and simply runs `claude update` a second time.